**Correcting a deck in the same Claude chat**

A same-chat correction is the way to fix a sales deck that Claude built. When your review turns up something wrong, such as a total or stage that disagrees with the CRM, tell Claude in the chat where the deck was made and ask it to correct the deck. Claude handles the revision, but one thing stays with you as the seller: any price or commitment you give a customer is your own decision.